A process is created for a reason, to close a gap or to make something work better, yet when the gap disappears the obsolete process seldom leaves by itself. Fiona Fung made this point at Code w/ Claude SF 2026 to explain what happened on the team she directs. When agentic coding became its default, a lot of existing processes stopped working, so new norms for planning, context gathering, code review and team makeup were written by the Claude Code team.